To open a session titled "My first session" for an agent configured in the Claude Console, a Python program passes three things: the title text, the agent's ID and the environment's ID. The last two are taken from Console. With Claude Managed Agents (beta), the Python SDK method that accepts them is reached through `client.beta` and is named `client.beta.sessions.create`:

```python
session = client.beta.sessions.create(
    agent="agent_01J8XkN5uT3vHpLqRfWdY2",
    environment_id="env_01K2mPsT7hNwR4jXuLvCqD8",
    title="My first session",
)
```